A developer who wants to turn natural language into complex SQL queries can learn the method from a guide in the Claude Cookbooks. The material combines prompting techniques with self-improvement and with RAG, short for retrieval-augmented generation, a way of supplying Claude with domain-specific knowledge. That guide is titled Text-to-SQL with Claude, and it is found at `capabilities/text_to_sql` in the anthropics/claude-cookbooks repository on GitHub.